**How to choose classic scopes for a Zoom Contact Center onboarding tool**

A tool that sets up contact center users touches four resources: users, roles, skills and regions. These steps match each task to a classic OAuth scope (a named permission for an app), following the `classic-scopes.md` reference in the Zoom plugin for Claude.

1. **Look up what exists.** `contact_center_user:read:admin` covers List users' profiles, Get a user's profile, List user templates, List user's devices and List user's queues. It also covers List users of a skill and Get an inbox's users.
2. **Create the profiles.** `contact_center_user:write:admin` covers Create a user's profile and Batch create user profiles, with matching single and batch APIs for updates, deletions and status changes. Assign inbox access users, Unassign inbox access users and Command control of a user belong to it as well.
3. **Give each person a role.** List roles, Get a role and List users of a role come with `contact_center_role:read:admin`. Assign a role comes with `contact_center_role:write:admin`, which also creates, updates, deletes, duplicates and unassigns roles and includes Delete role privileges.
4. **Attach skills.** `contact_center_skill:read:admin` gets and lists skills and skill categories and offers List user's skills. `contact_center_skill:write:admin` provides Assign user's skills and Unassign user's skill, and it creates, updates and deletes skills and skill categories.
5. **Place users in a region.** Get a region, List regions and List a region's users fall under `contact_center_region:read:admin`. Assign users to a region falls under `contact_center_region:write:admin`, along with creating, updating and deleting a region.